**Q: I think I manage a few Slack channels in Claude Tag, but I've lost track. Is there somewhere that lists them, and can I change workspace settings from there?**

Go to `claude.ai/admin-settings/claude-tag`. Channel managers see their assigned channels on that page.

You can't change workspace settings there, though. Organization and workspace settings are read-only for channel managers, because this Enterprise plan role covers setting up Claude in specific channels only, such as the default model, repositories, credentials, plugins, and channel instructions. The other settings stay with Owners, who can delegate most of them on the Enterprise plan through the **Claude Tag Admin** permission. Whoever adds channel managers should tell them about it when adding them.